**Q: I've used Claude on the Free plan for a while. As I understand it, paying gets me more models and tools in voice mode but no extra languages. Is that correct?**

That's correct, according to Anthropic's July 23, 2026 announcement of the voice mode beta update. On the Free plan, Claude's voice mode already includes every available language, along with Claude Haiku and one connected tool, meaning a service such as Gmail or Slack that you've connected to Claude. A paid plan adds two things. You get the other models, Claude Opus and Claude Sonnet, and voice mode can reach all of the tools you've connected instead of a single one.